**Q: I heard web fetch is restricted on Azure-hosted Microsoft Foundry, so I guess only a few Claude models get it. Which ones?**

All of them. The restriction is on the tool version rather than the model. On Microsoft Foundry deployments hosted on Azure, every model can use the web fetch tool through the Messages API, as long as the tool type is `web_fetch_20250910`:

```json
{"type": "web_fetch_20250910", "name": "web_fetch"}
```

That is the basic fetch version and the only one supported there. Types such as `web_fetch_20260209`, `web_fetch_20260309` and `web_fetch_20260318` are not supported on Azure-hosted deployments with any model. As a result, dynamic filtering (code-based filtering of fetched content), response inclusion and cache bypass are unavailable on those deployments.